A QA tester at a toy retailer needs to know what the shopping assistant can always do, whichever features the team has switched on, so that she can write tests that apply everywhere. In the anthropics/commerce-agents reference, every shopping agent carries a set of base tools in addition to the tools of its flows, the areas of work that `/add-commerce-flow` adds.

The base tools are `load_skill`, `get_cart`, `add_to_cart`, `update_cart_item`, `remove_from_cart`, `get_preferences`, `get_fulfillment_options`, `checkout` and `present_suggestions`. One more is conditional: `present_disclosure` is included when `enable_disclosures` is set.

The commerce-builder plugin's `/add-commerce-flow` command has these base tools pinned once in eval cases. Among the pinned behaviors, a browse turn never writes, and checkout is staged and never reported as placed.